"It should only be 354 more," says the developer of a wine-pairing app on Claude Sonnet 5, who treated that figure as the whole price of letting Claude query the cellar list. The measured counts run higher.

The 354 tokens cover only the tool use system prompt that the Claude API adds automatically on Claude Sonnet 5 with `tool_choice` `auto` or `none`. Per-model counts like this one exclude three further sources of tokens:

- The `tools` parameter, meaning each tool's name, description and schema.
- `tool_use` content blocks, which hold Claude's calls and count in both requests and responses.
- `tool_result` content blocks, which carry the app's answer back to Claude in requests.

For the wine app, the cellar tool's definition, Claude's call for reds that suit lamb, and the list of bottles sent back each need a line in the estimate beside the 354.